Key policy replacement is how an existing AWS KMS key is made usable for Claude customer-managed encryption keys (CMEK). The standard CMEK policy has three statements: `AccountRootAdmin`, `AllowAnthropicCMEKCrypto` and `AllowAnthropicCMEKDescribe`. One case needs more than that. When the key whose policy is being replaced already protects Claude data, the new policy must include one additional statement.